**Choosing a worker when a self-hosted session needs memory**

The choice of worker decides whether a self-hosted Claude Managed Agents session can use persistent memory. With `ant beta:worker`, the CLI worker, stores are not mounted. With the SDK worker in Python, TypeScript or Go, every store is downloaded to its `mount_path`, and changes are sent back at intervals. Claude Platform on AWS does not offer this capability for self-hosted environments. Among resource types, a session on a self-hosted environment accepts just one, the memory store.